`workspace_id` and `service_account_id` are the two path parameters of Update Service Account Workspace Member, the beta Claude API endpoint for changing a service account's role in a workspace. Both are strings. The first is the ID of the workspace, and the second is the ID of the service account whose role changes. They appear in that order in the path:

```
POST /v1/organizations/workspaces/{workspace_id}/service_accounts/{service_account_id}
```